**Q: I assumed an AI analyst like Orion by Gravity only does anything once I sit down and ask it a question. Is that how it's described?**

No, the Claude marketplace listing for Orion by Gravity describes something more continuous. It says Orion works around the clock, in these words: "Orion works 24/7, analyzing trends, uncovering opportunities, and teeing up your next move before you even log in."

That claim names three activities: analyzing trends, finding opportunities and preparing the user's next move. According to the listing, this happens before the user logs in, which fits its description of Orion as an "autonomous AI analyst." The plugin also includes a tool named `ask_orion`, alongside tools such as `list_recommendations`. The 24/7 description is the listing's own claim about the product.